**Q: We're a clinic group evaluating Claude. Does Anthropic sign BAAs at all, and for which products?**

Yes. Anthropic provides a Business Associate Agreement (BAA) that covers its HIPAA-ready commercial services. Examples are use of the first-party API, Claude in Microsoft Foundry, and Claude Enterprise plans.

Plan for some restrictions. As part of the BAA, customers of these HIPAA-ready services are subject to certain configuration requirements, and there are limitations on which features and integrations are available. Coverage also isn't automatic. A standard Claude Enterprise plan has no BAA coverage until a Primary Owner takes action, and not every API feature is covered, so check each feature you intend to use.